**Q: Claude API, one federation rule: which endpoints fetch it and edit it?**

Use the rule's own path, which ends in its ID. **GET** fetches the rule and **POST** updates it:

```
GET  /v1/organizations/federation_rules/{federation_rule_id}
POST /v1/organizations/federation_rules/{federation_rule_id}
```

The beta organization reference names these Get Federation Rule and Update Federation Rule. The `{federation_rule_id}` segment is what separates an update from a create, since a **POST** to `/v1/organizations/federation_rules` without an ID creates a new rule.

For both calls, authenticate with an OAuth access token that has the `org:admin` scope. It can come from `ant auth login --scope org:admin` or from a workload identity federation rule. Admin API keys do not work here.